**Decision Guide: Which Amazon Selling Partner Command Fits the Problem?**

Sellers who have connected Amazon Seller Central to Claude through the Amazon Selling Partner plugin, currently in beta, have three slash commands available: `/sp-sales-drop`, `/sp-stockout-check` and `/sp-fix-listing`. The symptom points to the command. Each description here reflects what the plugin's Claude marketplace page states.

**If sales have fallen and the cause is unknown,** use:

```
/sp-sales-drop
```

This command diagnoses why Amazon sales dropped and returns safe next steps.

**If the worry is running out of stock,** use:

```
/sp-stockout-check
```

It examines FBA inventory for stockout risk, the risk that a product runs out. The options that it offers concern restocking or price, and they come with the seller's approval.

**If listings are suppressed or inactive,** use:

```
/sp-fix-listing
```

The command finds those listings and fixes them, again with the seller's approval.

**If a listing can't be bought and the seller wants to know why,** the relevant component is a skill, `listing-buyability`. That skill works out the reason a listing isn't buyable and passes on both the specific cause and the next step. Its method is to check the three things that make a listing buyable, which include a complete product and a valid purchasable offer.

The descriptions of `/sp-fix-listing` and `/sp-stockout-check` both carry the phrase "with your approval." More broadly, the marketplace page says that sellers review and approve every action taken through the plugin.